**Q: I've heard that if I ask the Couchbase plugin for Claude a data question in plain English, the query it writes is read-only and it runs the query for me too. Do I have that right?**

You do. That describes the `couchbase-natural-language-querying` skill in the Couchbase plugin. According to the plugin's Claude marketplace listing, the skill turns a plain-English data question into a read-only SQL++ query, then runs the query and returns the results. The listing also says what the query is based on: it is grounded in the live cluster's schema, sample data and indexes. The sequence therefore goes from your question to a read-only SQL++ query built on those three things, and then to the results from your cluster.